Someone who wants to ship packages from Claude, including processing a batch of shipments from CSV files, can find a plugin for that purpose in the Claude marketplace. Besides CSV batch processing, it offers customs declarations, address validation, package tracking, label generation and rate shopping across multiple carriers. That plugin is Shippo, and its page is claude.com/marketplace/plugins/shippo.